`misc/metaprompt.ipynb` is a notebook in the `anthropics/claude-cookbooks` GitHub repository, and it holds the Claude Cookbook's metaprompt recipe. Its job is prompt generation: a developer who has no first draft prompt can use it to generate one, then improve that draft through prompt engineering. The notebook opens in Google Colab at this address:

`https://colab.research.google.com/github/anthropics/claude-cookbooks/blob/main/misc/metaprompt.ipynb`